White, yellow and gray show a cell's state at a glance: white for answered, yellow for either `unclear` or `needs_review`, and gray for `not_present`. Hovering over a visible cell reveals its quote through a comment in Excel or a note in Google Sheets. The quote and its location are also stored in a hidden source column paired with each data column. This layout is what the `/tabular-review` skill of the corporate-legal plugin (anthropics/claude-for-legal) specifies for its spreadsheet output.